An engineer at an accounting software firm, Jonas, has an idea for his AI integration: hide the "post invoice" operation until the client has first called "open ledger" on the same connection, then reveal it.

Model Context Protocol (MCP) version 2026-07-28 rules that design out. A server that declares the `tools` capability, meaning it offers operations a language model can invoke, MUST answer `tools/list` requests with the set of tools currently available to the requesting client. The set MAY be empty, and it MAY change over time. It MUST NOT vary per-connection, however, and it MUST NOT change as a side effect of other requests on the connection. Unlocking one tool because another was called is exactly such a side effect, so Jonas drops the idea. One permitted variation is by the authorization presented on the request itself.